**Taking elements off a Zoom Layers canvas**

Each kind of element on a Zoom Layers canvas is removed in its own way. A participant's video is identified by `participantUUID`; the older `participantId` is deprecated and should not be used. A static image is identified by the ID that came back in the `drawImage` response. The webview is only hidden, so the app behind it continues to run. The Layers API reference of the partner-built Zoom plugin (Anthropic's knowledge-work-plugins repository) names the Zoom Apps SDK calls as `clearParticipant({ participantUUID })`, `clearImage({ imageId })` and `clearWebView()`.